A PHP help desk widget should display Claude's replies and also show a small notice each time the assistant uses a function. The developer wants this without coding the back-and-forth with the API. The Anthropic PHP SDK's tool runner (beta) runs the tools and yields Claude's messages, which can be inspected block by block.

The runner comes from `$client->beta->messages->toolRunner(...)` and is walked with `foreach`. In this example with Claude Opus 5.6, `$getWeather` and `$calculateSum` are previously defined `BetaRunnableTool` objects.

```php
$runner = $client->beta->messages->toolRunner(
    maxTokens: 1024,
    messages: [['role' => 'user', 'content' => "What's 15 + 27?"]],
    model: Model::CLAUDE_OPUS_5_6,
    tools: [$getWeather, $calculateSum],
);

foreach ($runner as $message) {
    foreach ($message->content as $block) {
        if ($block instanceof BetaTextBlock) {
            echo $block->text, "\n";
        } elseif ($block instanceof BetaToolUseBlock) {
            echo "[Tool call: {$block->name}]\n";
        }
    }
}
```

A `BetaTextBlock` carries prose in `text`, and a `BetaToolUseBlock` carries the called tool's `name`. Both classes are in `Anthropic\Beta\Messages`.